The string `managed-agents-2026-04-01` names the beta header that requests must carry when they use cloud sandboxes in Claude Managed Agents. A cloud sandbox is the isolated Linux container that each agent session receives from a `type: cloud` environment, and the feature is in beta on every model. No other beta header is listed as required for cloud environments, so this single value is the whole header requirement:

```text
managed-agents-2026-04-01
```